The Roam Research connector marks Claude's work with its own authorship. Whenever Claude makes a change in a connected Roam graph, that change is attributed to a distinct author labeled "(AI)" within the graph. This applies to every change Claude makes, and the connector's marketplace listing on claude.com says the purpose is to keep AI edits always easy to find and review.